**Q: So if the algorithmic-art skill insists on Anthropic branding, my artwork has to be painted in Anthropic's colors too? That would be pretty limiting.**

No, the requirement is narrower than that. The algorithmic-art skill in the anthropics/skills GitHub repository states it as "Keep Anthropic branding (UI styling, not art colors)". The branding applies to the interface of the HTML artifact, meaning the UI colors, fonts and gradients that come from the template `templates/viewer.html`. The colors of the artwork itself fall outside that rule. For those, the skill's craftsmanship criteria ask Claude for color harmony: thoughtful palettes rather than random RGB values.